Halfway through a refactor, Kwame's session fails on a message with an error that names a model he never selected. His company runs a Claude Code self-hosted environment (public beta, Team and Enterprise plans), and its runners send model requests to Amazon Bedrock.

An error like this can appear on Amazon Bedrock or Google Cloud's Agent Platform when the cloud account doesn't serve a model the session calls. Sessions can use more than the model a developer picks, so the cloud administrator enables three groups:

* the models developers can choose
* the background model, described with the provider's "Pin model versions" settings
* the classifier model that auto mode uses

On Amazon Bedrock there is a second step: each of those models has to be allowed in the IAM policy that the sessions' identity uses. Kwame passes the model name from the error to the administrator, who checks both places.